**Automatic caching in the Claude API**

Automatic caching is the recommended way to use Claude prompt caching, the feature that caches large context to reduce costs. It is enabled by a top-level `cache_control={"type": "ephemeral"}` argument, which caches the last cacheable block in the request. Individual content blocks need no annotation. With the Python SDK:

```python
response = client.messages.create(
    model="claude-opus-5-6",
    max_tokens=16000,
    cache_control={"type": "ephemeral"},
    system="You are an expert on this large document...",
    messages=[{"role": "user", "content": "Summarize the key points"}]
)
```